**Q: The Postman plugin for Claude Code is basically just for running API tests, right?**

No, testing is only one of seven jobs it covers. According to its listing in the Claude plugin marketplace, the Postman plugin for Claude Code lets you sync collections, generate client code, discover APIs, run tests, create mocks, publish docs and audit security. So besides test runs, the listing claims help with finding APIs in the first place, producing client code to call them, standing up mocks, publishing documentation and checking security. The listing groups all of this under the heading of full API lifecycle management, and it credits the Postman MCP Server as what powers the plugin.